Word, Excel, PowerPoint, and PDF are the file kinds from which Anthropic reads Microsoft Purview Information Protection labels for the beta file checks in Claude Enterprise Inference hooks. The result goes into the file frame, the message that the organization's AI security server receives about an upload before returning its verdict. Anthropic takes the labels from the file's own bytes. The **Send file content** switch has no bearing on that read, which happens the same way with the switch on or off.